**Q: Is there a way to look for community-written legal skills from inside Anthropic's legal plugins, without going hunting on GitHub myself?**

Yes. The Legal Builder Hub plugin (`legal-builder-hub`, in Anthropic's GitHub repository anthropics/claude-for-legal) includes a skill called registry-browser. It searches your watched registries, meaning the skill collections on your watchlist, for community legal skills. It lists the matches with their descriptions and offers to show the full SKILL.md file, which holds a skill's instructions, before you install anything. You invoke it like this, optionally followed by a search query:

```
/legal-builder-hub:registry-browser [search query]
```

The query can be left off, since the argument is optional.